**`old_str` and `new_str` in the `primes.py` fix**

`old_str` and `new_str` hold the before and after text of a `str_replace` call to the Claude API text editor tool. In an example where `claude-opus-5-6` repairs a syntax error in `primes.py`, the two values differ only by a trailing colon. Each one starts with the four spaces that indent the line in the file. `old_str` must match exactly, whitespace and indentation included.

```json
{
  "command": "str_replace",
  "path": "primes.py",
  "old_str": "    for num in range(2, limit + 1)",
  "new_str": "    for num in range(2, limit + 1):"
}
```